# Troubleshooting: an MCP SEP's label and file disagree about its status

**Applies to:** proposals (SEPs) in the Model Context Protocol specification repository under SEP-1850, the pull request-based workflow created on 2025-11-20. SEP-1850 is Final and stands as a historical record of the process as accepted.

**Symptom.** The pull request carries the `draft` label, while the markdown file in `seps/` says `In-Review`.

**Which one counts?** The file. SEP-1850 makes the markdown file the canonical record, because it is versioned with the proposal. The label mirrors it.

**Check the value.** A valid `Status` is one of eight: Draft, In-Review, Accepted, Rejected, Withdrawn, Final, Superseded or Dormant. Labels match these, as in `draft`, `in-review`, `accepted` and `final`.

**Fix, if you are the sponsor.** The sponsor is the Core Maintainer or Maintainer championing the SEP, and applying a matching label is a requirement of that role. Confirm that the `Status` field is accurate, set the label to agree with it, and announce any change of status in a PR comment.

**Fix, if you are the author.** Leave the field and the labels alone. Only sponsors should modify them, so ask your sponsor to make the correction.

**Why a stale label matters.** Labels let people filter and search SEPs by status on GitHub without opening any files, and they show each proposal's state directly in PR lists. A wrong label puts the SEP in the wrong filtered view, which brings back the friction that labels were meant to remove for maintainers handling several SEPs at once.